Loading a model costs more time than scoring an additional binder–target complex, and a cluster adds scheduling and image start-up to each job it launches. Launching a separate run for every candidate binder would pay those costs again and again. Grouping 50–200 candidates into a batch and giving each tool a single run (or job) per batch avoids that. In the binder-gauntlet step catalogue, `steps.md` in anthropics/life-sciences, this is called the batching rule.